**Q: I inherited a script that calls `user_cost_report` and `usage_report` under the Claude API's analytics path. My understanding is that these are labeled legacy. Correct?**

Yes, both are marked [Legacy] in the Claude API beta reference, along with two related endpoints. All four are GET requests under `/v1/organizations/analytics/`, and all four cover a date range:

- `usage_report` (Get Token Usage Over Time) returns token usage over time.
- `user_usage_report` (Get Per-User Token Usage) returns token usage per user.
- `cost_report` (Get Cost Over Time) returns cost in USD over time.
- `user_cost_report` (Get Per-User Cost) returns cost in USD per user.

Your script is therefore fetching per-user cost and token usage over time from two of the four legacy analytics endpoints.